**Compaction, context editing and threads through a Google Cloud project**

Threshold compaction and on-demand compaction are both offered in beta on Claude Models on Google Cloud (Anthropic managed), the Anthropic-run Claude API with Google Cloud access and billing. Three other features for long conversations share that status: context editing, message threads and Resumable Messages. Mid-conversation system messages are the exception, as they have no beta label. Two features listed under them do have one, namely mid-conversation tool changes and turn-scoped system messages.